**Odd one: a setting in our org meets the recommendation, yet the Compliance API security posture endpoint says `failed` with no attestation. How can that be?**

Someone may have attested the control as Failed (`control_failed`). The response never shows that kind, so `attestation` stays `null`, but the attestation still affects the result while it is in effect:

| Control | `status` | `rating` |
| --- | --- | --- |
| Manual | `failed` | `failed` |
| Automatic, check passed | `failed` | `failed` |
| Automatic, check failed | Whatever the check gives | `failed` |

Your case fits the middle row, where the Failed attestation overrides a passing check. On an automatic control whose check already fails, the status does not change, so a `review` remains `review`. The Activity Feed records these attestations if you want to confirm.